**A complete Go program that prints Claude's Bedrock reply**

No AWS keys appear in this Go program, yet it authenticates to Amazon Bedrock and prints an answer from Claude Opus 4.6.

```go
package main

import (
	"context"
	"fmt"

	"github.com/anthropics/anthropic-sdk-go"
	"github.com/anthropics/anthropic-sdk-go/bedrock"
)

func main() {
	client := anthropic.NewClient(
		bedrock.WithLoadDefaultConfig(context.Background()),
	)

	message, err := client.Messages.New(context.Background(), anthropic.MessageNewParams{
		Model:     "global.anthropic.claude-opus-4-6-v1",
		MaxTokens: 256,
		Messages: []anthropic.MessageParam{
			anthropic.NewUserMessage(anthropic.NewTextBlock("What is a goroutine?")),
		},
	})
	if err != nil {
		panic(err)
	}
	fmt.Println(message.Content)
}
```

Because Claude Opus 4.6 lacks Bedrock support for API version `2026-10-21`, the latest SDK's default, build against the last major version before it. Credentials are drawn from the default AWS provider chain, and the option responsible is `bedrock.WithLoadDefaultConfig`.